Dmitri's script asks Claude for a database query and always grabs the first item of the reply, `response.content[0]`. He assumed the answer would sit there, and a teammate reviewing his Python code flagged the line as fragile.

The teammate is right. A Claude Messages API response holds a list of content blocks, each with a `type`, and with `claude-opus-5-5` that list can start with a thinking block rather than the answer. Code should look for the text block instead of trusting position zero. The Claude Cookbook notebook "How to make SQL queries with Claude" does this with the Anthropic Python SDK:

```python
sql = next(block.text for block in response.content if block.type == "text").strip()
```

This expression walks through `response.content`, takes the first block whose `type` is `"text"`, reads its `text`, and trims surrounding whitespace. Dmitri's script then gets the SQL whether or not a thinking block comes first.